**New to trade studies here. When comparing design variants with the claude-for-manufacturing plugin, can I just treat the biggest number as the winner on every criterion?**

No. The plugin's variant manifest contract, which defines what the `design-space-explore` skill passes to the `trade-study-report` skill, calls for a direction on each criterion individually. Some criteria are lower-is-better, with mass and cost as its examples, while others are higher-is-better.

The contract warns: "Getting this wrong silently inverts the result." In its worked example, variant V-001 has a mass of 0.351 kg and V-002 has 0.418 kg. With mass correctly set as lower-is-better, V-001 leads on that criterion. Flip the direction and the heavier V-002 comes out ahead, with nothing flagging the mistake.